An oncologist wrote up her own notes on a drug class before asking Claude to forecast a trial's chance of success. Reading a prompt from the run, she sees it refer to the "intake" and wants to know whether that word covers her notes and where they are kept.

In the Clinical Trial Forecast skill from the anthropics/life-sciences repository, the "intake" that a prompt mentions is one file in the project folder:

```
intake/notes/background.md
```

The skill spells this mapping out because a prompt's file layout can differ from the run's. It comes with a condition: the mapping applies when the person supplied background. Since the oncologist did supply some, a helper agent that meets the word "intake" in its prompt takes it to mean intake/notes/background.md, and she can open the same file to see what the helper is pointed to.